Who controls a file, and whether the user expects it to be obeyed, determines where it may appear in a request to Claude. Text editable by others that the user would not expect Claude to trust is limited to a `tool_result` block. If the user does expect Claude to follow the file, it may be placed in a user message. If it is an instruction file that nobody but the developer controls, it may be sent as a system message.